Before Claude can classify a single support ticket, a developer needs the tools to call it and material to test it on. Calling it takes an installed Anthropic SDK plus a Claude API credential, for example CLI sign-in when working on a personal machine or Workload Identity Federation when the caller is a service. Testing takes a sample of past support tickets. The developer also has to be able to reach the existing ticketing system and know how it works. Together these make up the prerequisites for ticket routing with Claude.